The support-desk runbook, `examples/support-desk/RUNBOOK.md` in the GitHub repository anthropics/single-agent-loop-kit, is a walkthrough for trying the kit on a small multi-agent system. It has Claude Code audit that system, fold one of its subagents, and show the before and after numbers. The system belongs to Tamberwick Home, an appliance retailer that is entirely made up. Its support agent lives in `app/` and is built as a router placed in front of six specialist subagents.